A managed services technician looks after Zoom Phone for several small offices and is writing a tool to add, change and remove the policy settings on their call queues. He needs to know whether the permissions for the queue itself are the ones to request.

The granular scopes reference in the partner-built Zoom plugin (in anthropics/knowledge-work-plugins) lists a distinct resource name, `call_queue_policy`, for these endpoints. Add a policy subsetting to a call queue uses `phone:write:call_queue_policy`. Update a call queue's policy subsetting uses `phone:update:call_queue_policy`. Delete a CQ policy setting uses `phone:delete:call_queue_policy`. Each OAuth scope is listed with an `:admin` or `:master` suffix.

For a tool that does all three with the `:master` form, he requests:

```
phone:write:call_queue_policy:master
phone:update:call_queue_policy:master
phone:delete:call_queue_policy:master
```